**Organization settings > Usage on self-serve Claude Enterprise plans**

Organization settings > Usage is where a self-serve Claude Enterprise organization gets stopped usage running again. Usage on these plans halts when the shared credit balance runs out or when a spend limit is reached. From this page, an Owner, a Primary Owner, or a custom role with the Billing permission set to "Can manage" can purchase additional credits or raise the spend limit. A reached limit stops usage even while credits remain, so it helps to check which of the two caused the stop.